**I can get logs, tickets, teammates' examples or generated prompts. Which should feed my Claude app's eval?**

*Experienced with ML testing, just unsure whether there's a ranking.*

There is a ranking. For realistic eval inputs, work down this list:

1. Production transcripts or logs, the highest-fidelity source.
2. Bug reports, support tickets and "this went wrong" examples.
3. Examples hand-written by the developer.
4. Inputs synthesized from the codebase (system prompt, tool descriptions, docs, tests), the lowest-fidelity source.

Use the first source that is both available and something the app's owner is comfortable using. With logs on hand, that points to item 1, provided they pass a usability check: no retention policy forcing deletion and no PII that can't sit in a repo. If they fail it, workarounds such as storing only identifiers exist.